**Checklist for clearing old results while keeping notes**

An agent that should drop old tool results yet retain saved notes needs three settings, all on the same Python `client.beta.messages.create` call to the Claude API:

- the beta flag: `betas=["context-management-2025-06-27"]`
- the clearing strategy: `context_management={"edits": [{"type": "clear_tool_uses_20250919"}]}`
- the note-keeping tool: `tools=[{"type": "memory_20250818", "name": "memory"}]`

These combine context editing (beta) with the memory tool. With Claude Sonnet 5.6 or Claude Opus 5.6 the API gives no warning as clearing nears, so check through testing that notes are written early enough.